**After `ant auth login`, do I have to tell Terraform where my credentials went?**

*New to this CLI. I expected to paste a token into the provider block.*

No pasting is needed. `ant auth login` saves your login in a profile, which is a named configuration file, and the Anthropic Terraform provider (beta) uses that profile. For a configuration that declares an `organization_id` variable, a first run at a terminal looks like this:

```bash
ant auth login
export TF_VAR_organization_id="00000000-0000-0000-0000-000000000000"

terraform init
terraform plan
terraform apply
```

Replace the zeros with your own organization ID, which `ant auth status` prints. One thing can get in the way: an exported `ANTHROPIC_API_KEY` or `ANTHROPIC_AUTH_TOKEN` overrides the saved login, so `unset` either variable first if your shell has it.